**Effort estimate: adding "use Celsius" after a tool call in Ruby and in C#**

Two agents, one in Ruby and one in C#, use the Claude SDK tool runner (beta), which repeats Messages API calls and executes tools. Both must send an extra user instruction once a tool turn has finished. The work differs by SDK.

**Ruby: one added line.** Step the runner with `next_message`. When it returns, that turn's assistant message and tool result are already recorded, so the instruction can be fed directly:

```ruby
message = runner.next_message
runner.feed_messages({role: "user", content: "Use Celsius."})
runner.run_until_finished
```

Between steps this is not a takeover, and `runner.params.update(...)` can alter request parameters in place at the same point. The estimate changes if the agent is written with `each_message` or `each_streaming`. Inside those blocks, `feed_messages` or a reassignment of `runner.params[:messages]` takes over history, and the runner skips its append for that turn.

**C#: rebuild the turn.** `PushMessages()`, like `SetParams()`, marks state as modified. The runner then neither appends the turn nor runs its tool calls, and the conversation stalls unless the code supplies the assistant message and a tool result. On a `tool_use` turn, with `toolUseBlock` holding the tool use block picked from `message`, the code runs the tool and pushes three messages in order:

```csharp
var toolResult = new BetaToolResultBlockParam(toolUseBlock.ID)
{
    Content = await getWeatherTool.ExecuteAsync(toolUseBlock, default),
};

runner.PushMessages(
    new BetaAssistantMessageParam
    {
        Content = new BetaMessageContentParam(
            JsonSerializer.SerializeToElement(
                message.Content.Select(block => block.Json).ToArray()
            )
        ),
    },
    new BetaUserMessageParam { Content = new List<BetaContentBlockParam> { toolResult } },
    new BetaUserMessageParam { Content = "Use Celsius." }
);
```

The C# task therefore covers tool execution, serialization of the assistant content, and message ordering.